Choosing an SMTP password for self-hosted Claude Managed Agents on Docker Compose? Avoid one that ends in a backslash or has a backslash directly ahead of a single quote, because neither can be used. Other single quotes are fine when escaped as `\'`. The password `don't-share`, for instance, is entered in the `.env` file as a single-quoted value of `CMA_MAIL__PASSWORD`:

```text
CMA_MAIL__PASSWORD='don\'t-share'
```